**Our chat app runs on the Claude Messages API. When I look at a trace, I want it attached to the person who was using the app. Which partner is aimed at that?**

Look at Mixpanel. Among Anthropic's tracing partners, it's the one whose stated offering is receiving Claude OpenTelemetry (OTel) traces tied to your users. A trace is the full record of one request through your system, made up of spans, which are single steps such as a model request or a tool use. The Claude API and the Anthropic SDK can both produce these for Messages API requests. Mixpanel is one of 19 partners, and any other platform that accepts the OpenTelemetry Protocol (OTLP) can receive the traces too.